The product manager of a debate practice app asks for a timeline of every restriction a user has ever had, with start and end dates. The developer hopes to read it straight off the user's profile in the Claude API.

A profile's `enforcement_actions` list shows only open actions. Each one has:

- `type`: `restriction` or `ban`
- `id`
- `reason`
- `opened_at`, a time
- `expires_at`, a time or `null`

After a `user_profile.enforcement_action_resolved` event, the resolved action is no longer in the list. The list suits a "currently open" panel, and a timeline requires the app to save each action while it's still visible. That event comes from organization webhooks (beta), and Anthropic doesn't send it because delivery isn't live. The field is left out when `anthropic-beta` has `user-profiles-2026-09-04` or an earlier user profiles beta.